A fitness coaching app shows a spinner whenever Claude's reply starts with "I'll", on the theory that those words signal a workout-history lookup. The spinner misses many lookups, because the opening sentence keeps changing.

In the Claude Messages API, the comments Claude writes ahead of a tool call follow no set template. Claude can word them differently and take a different approach from one response to the next. Application code should handle that text the way it handles any other text from the assistant, and shouldn't assume a particular prefix, layout or formatting convention.

The structured signal is elsewhere in the response. A tool call appears in the `content` array as a block whose `type` is `tool_use`, with `id`, `name` and `input` fields. The app can trigger its spinner on that block and simply display the preceding `text` block as part of the conversation.